Gareth, a civil engineer on Windows, files everything carefully. He renamed his claude.ai export, compressed it again with some notes, and stored it many folders deep in an archive. When he picks it with **Choose file…** in the import wizard of Claude Desktop on third-party (3P), the import fails with a code under the message.

Two rules apply to importing with **Choose file…**. Each `.zip` file must be used as it was downloaded, neither renamed nor compressed again. On Windows, the full path of each file must also stay under 260 characters, and moving the file to the Downloads folder is one way to keep it short. Gareth goes back to the `.zip` files as he downloaded them, places them in Downloads, and runs the import again from **Settings > Import & export**.